**Managed Postgres, pull request deploys and custom domains on AWS Amplify Gen 3**

A managed Postgres backend with sign-in and row level security is one of five areas that a Claude marketplace plugin lists for AWS Amplify Gen 3. The other four are deploys from Git and from pull requests, environments, custom domains, and logs. All five appear in the marketplace description of the plugin called AWS Amplify, which is for deploying and hosting websites and web apps on AWS.